**A clean start for the build in Claude Code**

Implementation in Claude Code benefits from two things at the outset: a clean context and a written statement of what counts as done. After a brainstorming conversation in which Claude interviewed you about a feature, both come from leaving that conversation and starting a new session for the build. The link between the two sessions is the spec Claude wrote out, and the reviewer is later directed to the same document. In the recommended interview workflow, that file is `SPEC.md`.